A developer maintaining a recipe app's meal-planning agents keeps a personal API key and a base URL exported in a shell profile. The same shell is about to run Docker Compose commands for an upgrade of self-hosted Claude Managed Agents.

Those exported values would reach the deployment. Compose passes `ANTHROPIC_BASE_URL`, `ANTHROPIC_API_KEY`, and `ANTHROPIC_AUTH_TOKEN` to the server, and the server uses them for model calls. In this case the server would pick up the developer's personal key and base URL.

Clear all three in the terminal where you run Compose commands:

```bash
unset ANTHROPIC_BASE_URL ANTHROPIC_API_KEY ANTHROPIC_AUTH_TOKEN
```

The upgrade also involves checking on sessions with `ant beta:sessions list --status running`. That command belongs in a second terminal that points to your server, which leaves the Compose terminal free of these variables.